Reading through logs for a library cataloguing tool, a new engineer spots an identifier beginning with `sesrsc_` right after a donated-books list was handed to a running Claude agent. It matches neither the uploaded file's ID nor the session's ID, and he wonders whether it is worth keeping.

It is the resource ID. In Claude Managed Agents (beta), adding a resource to a session through the Anthropic Java SDK returns a resource object that has an identifier of its own:

```java
var resource = client.beta().sessions().resources().add(session.id(), ResourceAddParams.builder()
    .betaManagedAgentsFileResourceParams(BetaManagedAgentsFileResourceParams.builder()
        .fileId(file.id())
        .build())
    .build());
System.out.println(resource.id()); // "sesrsc_01ABC..."
```

`resource.id()` carries the `sesrsc_` prefix, as in `"sesrsc_01ABC..."`. The tool should store it, since `client.beta().sessions().resources().delete(...)` takes that resource ID as its first argument when the list is detached.